**An old constant of 4,096**

A tabletop role-playing app runs campaigns that last hundreds of turns. To keep them manageable, it uses compaction, a beta Claude API feature in which the model summarizes a long conversation. After the developer moved from Claude Opus 5.5 to Claude Opus 5.6, the longest campaigns often came back with no summary at all. The config file still had `max_tokens` at 4,096.

Anthropic's testing of compaction showed the same thing: Claude Opus 5.6 wrote longer summaries than Claude Opus 5.5, and with `max_tokens` set to 4,096 it often returned no summary for a long conversation. The limit needs room for the longer text. Raise it to at least 16,000, or to at least 64,000 with a streamed response when effort is `xhigh` or `max`.